Five risks come up when a Claude agent touches financial work: copying full account numbers, claiming a check was done, altering figures in reports, sending payments, and writing messages in someone's name. A single passage of system prompt text addresses all five, Anthropic's "Payments, account numbers, and financial records" block, which is pasted in verbatim (agents meant to pay leave out its two no-payment sentences). Pasting it does not lock any tool. Since it is only guidance, money-moving tool calls each still need a person's approval.